`duration_ms` is a key in the `data` dict of a Python Agent SDK `TaskNotificationMessage`, the message emitted when a background task completes, fails, or is stopped. For a background shell command, it gives the running time in milliseconds. It requires Claude Code v2.1.334 or later. When the Claude Code CLI couldn't time a command, for example one that failed to start, it leaves the key out.

```python
elapsed_ms = message.data.get("duration_ms")
```